The community values doc is a work item of the MCP Governance Working Group, the body that stewards governance documentation and stated values for the Model Context Protocol. The goal is to make the document public under `docs/community/`. Of the six active work items in the group's charter, this is the only one marked In progress; the other five are marked Planning. Its target date is 2027-02-28, and its champion is Sarah Novotny.